**Q: Claude Haiku 5.5 versus Haiku 4.5 for a 150,000-token prompt. Is the newer one still cheaper at that size?**

Per token, yes, though the gap narrows. Claude Haiku 5.5 has two price tiers, divided at a prompt size of 100,000 tokens. Prompts up to 100,000 tokens pay $0.10 for base input and $0.50 for output per million tokens (MTok). Prompts over that size pay $0.50 for base input and $2.50 for output, and a 150,000-token prompt falls there.

Claude Haiku 4.5 has one listed tier: $1 input and $5 output per MTok. Haiku 5.5's rates are thus half of Haiku 4.5's for long prompts and one tenth for shorter ones. Haiku 5.5 uses the newer tokenizer of Claude 4.7 and later models, which produces approximately 30% more tokens for the same text.